**Q: I always tune `temperature` for my prompts. Can I keep doing that on Claude Sonnet 5.5 if I leave thinking out of the request?**

No. Claude Sonnet 5.5 (`claude-sonnet-5-5`) rejects non-default values for `temperature`, `top_p` and `top_k`, and that holds with or without thinking. The rejection works the same way as for the legacy thinking form `{"type": "enabled", "budget_tokens": N}`, which this model answers with a 400 error.

When you move Messages API code to Claude Sonnet 5.5, remove any custom values for those three parameters, along with any `budget_tokens` setting. Leaving out the `thinking` parameter also doesn't change the mode on this model: adaptive thinking, where the model decides how much to think, is the default when `thinking` is omitted. One related limit applies to Claude Sonnet 5.5 as well: you cannot pre-fill assistant responses.